**Tidying up my MCP tunnel compose file. Is `network_mode: "service:mcp-proxy"` safe to delete?**

Keep it. In the Docker Compose deployment of MCP tunnels on Claude Platform (research preview), that setting on the `cloudflared` service places it in the network namespace of the `mcp-proxy` service. Sharing the namespace is what lets `localhost:8080` inside the cloudflared container reach the proxy, and cloudflared forwards to exactly that address:

```yaml
cloudflared:
  command: tunnel --no-autoupdate run --url http://localhost:8080
  environment:
    - TUNNEL_TOKEN
  network_mode: "service:mcp-proxy"
```

The two lines work as a pair: `--url` names the forwarding target, and `network_mode` makes the target reachable. Both install paths, with and without programmatic access, include this setting.